**Who on the customer side signs off on linked billing, and where?**

Someone who holds the Admin or Billing role in the customer's Claude Platform organization. Linked billing, which Anthropic announced in beta on November 17, 2026, lets a product built on the Claude API bill a customer's usage to that customer's organization, and the link between the two needs this approval. The approver gives it on a page hosted by Anthropic. If you are the customer and hold neither role, you'll need a colleague with the Admin or Billing role to approve the link.